**If I schedule a recurring task with Claude Tag, it's tied to me and only I can edit it, right?**

No, it belongs to the channel. Claude Tag calls these scheduled tasks routines, and each one posts its results in its channel, where everyone can see them. Anyone in that channel can list the routines or change them, whether or not they set them up. A teammate could, for example, ask @Claude what routines exist in the channel and then describe a change to the weekly digest you created. Expect both the output and the control of your routine to be shared with the other people in the channel.